**Q: I've been reading the commerce-agents code, and my understanding is that storefront-mcp-server creates a separate executor for every MCP connection rather than sharing one. Is that right? And does the hosted agent get its own version of the tool schemas?**

You're right about the executor. In anthropics/commerce-agents, storefront-mcp-server runs its tools through `shopping_agent.executor` with one executor per connection. That also means one provenance record per connection. This is the record that product reads such as `search_products` write to and that the cart writes are gated on.

The schemas are not special to the hosted agent. Each tool is listed under the registry's description and input schema, so the agent on Managed Agents sees the same tool contract as the repository's other two paths.